**Exercises with solutions: reading Claude Enterprise Analytics API fields**

Assume chats in Chat and Cowork unified that the November 20, 2026 session rule had reached. Under it, a session lasted from Claude's first successful Bash command, file creation, or file edit on a UTC day until that day ended. `chat` and `sessions` are the objects in `chat_cowork_unified_metrics`, returned by List User Activity.

**1.** A user sends four messages, Claude creates its first file of the day, and the user sends two more. Where do they count?
*Solution:* Four counted in `chat` and two in `sessions`. Tool actions and file edits during the session belonged to `sessions`. Such splitting is why `message_count`, `action_count`, and `file_edit_count` could move either way, while `sessions.distinct_session_count` could rise, or fall for some users.

**2.** Does a message that counts in `sessions` affect `chat.distinct_conversation_count`?
*Solution:* Yes. Any message made the chat count there for that day, so the figure could grow. Artifact counts could also move between the two objects.

**3.** A connector is used after the session starts. Which object records it?
*Solution:* In most chats `sessions` did, because `connectors_used_count` and `distinct_connectors_used_count` were divided as messages were. Their combined totals could be higher or lower.

**4.** Which Get Connector Usage fields could undercount?
*Solution:* `individual_auth_distinct_user_count` and `managed_auth_distinct_user_count` could, until a fix reported on November 23, 2026 added most missing users for most organizations, in data for November 19, 2026 (UTC) and later.

**5.** Explain a `plugin_name` of `third-party` and a `null` `attributed_list_price`.
*Solution:* The API did not receive names for some skills and plugins that Anthropic did not make. Get Plugin Usage could label such plugins `third-party`. Get Skill Usage could leave these chats out of such skills' spend, which could lower `estimated_overage_spend` and make `attributed_list_price` lower or `null`.